Faster inference on Claude does not involve a separate endpoint. A request at standard speed and a request with `speed: "fast"` both go to `/v1/messages` in the Messages API, and that is why zero data retention (ZDR) applies under either setting. One caveat remains attached to the eligibility: Covered Models are subject to restrictions. The feature behind the `"fast"` value is fast mode, whose ZDR status is eligible.